Part 2 of the cold-start interview in Anthropic's privacy-legal plugin runs 3-4 minutes and captures the team's negotiating positions on data processing agreements (DPAs). The `/dpa-review` skill uses these positions to redline every inbound DPA against the team's standards, fallbacks and never-accepts. The cold-start-interview skill warns: "Wrong positions here = wrong redlines every time." It also observes that most privacy teams have DPA positions but rarely write them down.